To make a TypeScript scholarship-deadline tracker faster, its developer starts all of Claude's browser actions at once and collects the results afterwards. By the time a failure shows up, the later actions have been handed over already.

A manual loop for the beta browser toolset in Anthropic's TypeScript SDK has to see each outcome before deciding on the next call, because the browser use tool requires stopping at the turn's first failure. Anthropic's example therefore awaits the calls one after another inside `for (const call of calls)`:

```typescript
const result = await browser.toolResult(call);
failed = result.is_error === true;
results.push(result);
```

`browser` is the driver, a subclass of `BetaAbstractBrowserToolset20260801`. Once `failed` is true, the remaining calls are answered with the error text `Not executed: an earlier action in this turn failed.` and are never passed to `toolResult`. The Python example does the same step without `await`: `result = browser.tool_result(call)`.